**Q: I'm new to C++ and writing my first listener class for the Zoom Windows Meeting SDK. The compiler says "No suitable user-defined conversion". What did I do wrong?**

Your method's signature doesn't exactly match the one in the Zoom SDK interface you are implementing. That is the cause given by the Virtual Method Implementation Guide in the Windows Meeting SDK skill of the partner-built Zoom plugin for Claude (GitHub repository anthropics/knowledge-work-plugins). A wrong parameter type or a missing `const` is enough to trigger it.

The fix is to open the SDK header file and copy the signature exactly, checking four things:

- `const` qualifiers
- pointer versus reference (`*` versus `&`)
- parameter order
- return type

Parameter names may differ from the header's, but types and order must match.